Three hours into debugging, the on-call engineer for a freight-quote portal has rechecked the app's signing key twice. People who logged in with a Claude account still can't renew their sessions, and each refresh returns `invalid_client`.

A failed client assertion, meaning the signed credential that authenticates the app, is only one cause of that error. In signing in with Claude, a refresh can also fail with `invalid_client` when **Offline access** is off on the app's **Permissions** tab. The engineer should open that tab and, if the setting is off, turn **Offline access** back on.

Refresh tokens that were still valid work again once the setting is restored, so clearing them during the outage would force needless logins. If the setting was on all along, the client assertion remains the thing to investigate. Signing in with Claude is a Beta Service, and this behavior can change.